**Q: The issuer my MCP client found is `https://auth.example.com/tenant1`. Do I just tack `/.well-known/openid-configuration` on the end?**

That URL is the last of three to try. When an issuer URL (the authorization server's identifier) has a path component, the Model Context Protocol (MCP) specification, version 2026-07-28, says clients MUST try metadata endpoints in this priority order:

1. OAuth 2.0 Authorization Server Metadata, path insertion: `https://auth.example.com/.well-known/oauth-authorization-server/tenant1`
2. OpenID Connect Discovery 1.0, path insertion: `https://auth.example.com/.well-known/openid-configuration/tenant1`
3. OpenID Connect Discovery 1.0, path appending: `https://auth.example.com/tenant1/.well-known/openid-configuration`

With path insertion, the well-known segment goes between the host and `/tenant1`. With path appending, it goes after `/tenant1`.